**I'm new to this. When a PDF form has no fillable fields, what does the file that tells the pdf skill where to write look like?**

That file is fields.json, described in the pdf skill's FORMS.md in the anthropics/skills repository. It has a `pages` list, where each item gives a `page_number` and page dimensions, and a `form_fields` list. Each field holds `page_number`, `description`, `field_label`, `label_bounding_box`, `entry_bounding_box` and `entry_text`. In the sample entries, a text field's `entry_text` has `text` and `font_size`, while a checkbox is marked with `{"text": "X"}`.

```json
{
  "pages": [
    {"page_number": 1, "pdf_width": 612, "pdf_height": 792}
  ],
  "form_fields": [
    {
      "page_number": 1,
      "description": "Last name entry field",
      "field_label": "Last Name",
      "label_bounding_box": [43, 63, 87, 73],
      "entry_bounding_box": [92, 63, 260, 79],
      "entry_text": {"text": "Smith", "font_size": 10}
    }
  ]
}
```